**My assignment logic only cares about the category, but agents want the one-line summary on their dashboard. Do I need two Claude API calls per ticket?**

One call covers both. Have the prompt ask Claude to put the summary in `<summary>` tags and the label in `<intent>` tags. Since each part sits in its own XML tags, regular expressions can extract them separately. In Python, with `text` holding the text of Claude's response:

```python
import re

summary_match = re.search(r"<summary>(.*?)</summary>", text, re.DOTALL)
intent_match = re.search(r"<intent>(.*?)</intent>", text, re.DOTALL)

summary = summary_match.group(1).strip() if summary_match else ""
intent = intent_match.group(1).strip() if intent_match else ""
```

You can then act on each value independently: `intent` alone decides who gets the ticket, while `summary` goes to the dashboard.